**The async subagents demo, step by step**

The async subagents demo in the Claude Cookbook's multi-agent orchestration recipe runs on the Anthropic Python SDK and `asyncio` with `claude-opus-4-8` (Claude Opus 4.8). All of its tools are custom. The lead spawns three helpers with `create_subagents`. Each helper sleeps N seconds, reports "done" to the lead through `send_message`, and calls `wait_for_message` to block for further instructions. Meanwhile the lead calls `get_status` while they run, picks up their reports with its own `wait_for_message` calls, and finally dismisses all three with `kill_subagents`.